**Annotated script: a training-schedule workbook for a running club**

This Python script asks Claude (`claude-opus-5-6`) for an Excel workbook through the Messages API. It relies on `xlsx`, one of the pre-built Agent Skills that Anthropic maintains, and on the Files API, which delivers the result.

```python
client = anthropic.Anthropic()

response = client.messages.create(                              # (1)
    model="claude-opus-5-6",
    max_tokens=4096,
    container={
        "skills": [{"type": "anthropic", "skill_id": "xlsx", "version": "latest"}]
    },
    messages=[{"role": "user",
               "content": "Create an Excel file with a 12-week running schedule"}],
    tools=[{"type": "code_execution_20250825", "name": "code_execution"}],
)

for item in response.content:
    if item.type == "bash_code_execution_tool_result":          # (2)
        result = item.content
        if result.type == "bash_code_execution_result":
            for file in result.content:
                info = client.files.retrieve_metadata(file_id=file.file_id)  # (3)
                data = client.files.download(file_id=file.file_id)           # (4)
                data.write_to_file(info.filename)
                print(f"{info.filename}: {info.size_bytes} bytes")
```

1. `container` selects the Skill by `type`, `skill_id` and `version`. The `tools` entry is mandatory, since Skills run through the code execution tool, and the chosen model must support that tool.
2. File IDs are buried in the tool results. The script keeps `bash_code_execution_tool_result` blocks, checks that their content has the type `bash_code_execution_result`, and walks that result's `content` list. The entries are `bash_code_execution_output` blocks with a `file_id` apiece.
3. `retrieve_metadata` describes the file. It supplies `filename`, and `size_bytes` gives the size in bytes. The ID passed in has a form like `file_011CNha8iCJcU1wXNR6q4V8w`.
4. `download` fetches the content. The object it returns has a `write_to_file` method, which saves the workbook locally under the name taken from the metadata.